**The `BetaSkill` object**

`BetaSkill` is the object returned by the Claude API's beta Create Skill endpoint (`POST /v1/skills`). It has seven fields: `type`, `id`, `created_at`, `updated_at`, `display_name`, `latest_version_id` and `source`. The `type` field is always `"skill"`. Both `created_at` and `updated_at` are ISO 8601 timestamps, recording when the Skill was created and when it was last updated.

```json
{
  "id": "skill_01JAbcdefghijklmnopqrstuvw",
  "created_at": "2024-10-30T23:58:27.427722Z",
  "display_name": "display_name",
  "latest_version_id": "latest_version_id",
  "source": {
    "type": "custom"
  },
  "type": "skill",
  "updated_at": "2024-10-30T23:58:27.427722Z"
}
```